# Orientation for Team and Enterprise members coming from the Claude Science desktop app

If you did research in the standalone Claude Science desktop app, your tools have a new home. The app has closed, and Claude Science (beta) is now turned on within Claude.

**Your earlier work.** Go to claude.ai/move-claude-science to add it to Claude.

**Getting access.** On Team and Enterprise plans, an Owner has to act before you can. Once Claude Science is available for your organization, the Owner opens **Organization settings > Claude Science**, selects **Set up** and follows the steps. You then visit claude.ai/science and select **Turn on Claude Science**. If an Owner installed it for you, that step isn't needed.

**The plugin names.** **Claude Science** is the general plugin, usable whatever your field of research. **Claude Science: Life sciences** names a group of plugins that cover multidisciplinary fields in biology, chemistry and clinical research.

**Projects.** The new version of projects is in beta, and it has a limit that matters in an organization. Claude Science works in projects that are private to you, but it doesn't yet work in shared ones. If your group keeps a shared project in the new version, do your Claude Science work in a private project. To involve colleagues, you can share an analysis or write up the results together.